A developer who wants to retire a custom Agent Skill (an uploaded folder of instructions, scripts and resources for Claude) doesn't have to clear out its versions one at a time. In the Claude Skills API, removing the Skill takes all of its versions with it, so none of them remains afterward. The Python SDK call that performs this removal is `client.skills.delete`, given the ID of the Skill:

```python
client = anthropic.Anthropic()
client.skills.delete(skill_id="skill_01AbCdEfGhIjKlMnOpQrStUv")
```